**Q: I have my `Server` and my STDIO transport in Kotlin. What actually starts the thing and keeps the function from returning right away?**

Create a session and wait for it to close. The Kotlin Model Context Protocol (MCP) weather server tutorial (MCP Kotlin SDK 0.16.0) ends `runMcpServer()` with this block, where `server` is the `Server` instance and `transport` is the `StdioServerTransport`:

```kotlin
runBlocking {
    val session = server.createSession(transport)
    val done = Job()
    session.onClose {
        done.complete()
    }
    done.join()
}
```

`server.createSession(transport)` starts the session. The `Job` named `done` acts as a signal: `done.join()` waits on it, and the `session.onClose` callback completes it. The server therefore keeps running until the session closes.